Kwame maintains data pipelines for a university research group, and he is setting up an agent to clean experiment files. His worry is where the limits live: he wants them applied by something separate from the agent, and he wants them to cover more than file access.

NVIDIA OpenShell works that way. As Anthropic's Claude changelog described it on Sep 28, 2026, OpenShell enforces rules outside the agent, and those rules govern four things the agent can reach: tools, files, network connections, and data.

Kwame can get this for agents built with Claude Managed Agents, because OpenShell can serve as the runtime for a self-hosted sandbox there, in public beta. His rules could then address which tools the cleaning agent uses, which files it opens, which network connections it makes, and which data it reaches, with enforcement sitting in OpenShell instead of in the agent.